**Q: I'm writing a typed HTTP client for the Claude API. Apart from authentication, which headers should my list-skills method expose, and do I mark them as required?**

Expose two, and mark both as optional strings. The List Skills endpoint (`GET /v1/skills`) accepts `anthropic-version` and `anthropic-workspace-id`, and it defines neither as required. A typical request to `api.anthropic.com` sends the version header with the value `2026-10-21` and leaves the workspace header out:

```bash
curl https://api.anthropic.com/v1/skills \
    -H 'anthropic-version: 2026-10-21' \
    -H "Authorization: Bearer $ANTHROPIC_API_KEY"
```

The example request for Claude Platform on AWS sends both, adding `-H "anthropic-workspace-id: $ANTHROPIC_AWS_WORKSPACE_ID"`. Keep these separate from `limit`, `page` and `source`, which are query parameters and go in the URL.